**We run Claude Managed Agents on our own server. Can it notify us when an agent does something risky, and do I configure that separately for each agent?**

It can notify you, and the email setup isn't per agent. On a self-hosted Claude Managed Agents server, the risk detection feature sends email in two situations: when a daily check finds new high-risk sessions, and when it pauses an agent.

To deliver those messages, you connect the server to an SMTP server, which is the mail server that accepts the outgoing email. That is done once, on the server. Order matters here: set up email first, and turn on risk detection for your agents afterward.